**Q: If we move to the Claude Enterprise plan, do MCP tunnels come switched on? I'd like to put a date on the project.**

The plan is required, but it doesn't turn the feature on. MCP tunnels, which let members reach private Model Context Protocol servers from claude.ai, are enabled by Anthropic one organization at a time. Nobody inside your organization can enable them in claude.ai, whatever their role.

There is one route to access: ask your Anthropic account team, and give them your organization ID. You'll find the ID under **Organization settings > Organization and access**. Check one more thing while you plan, because some compliance configurations, such as the HIPAA configuration, rule out tunnels even on the Enterprise plan.